The `(case, rep)` slot in `results.jsonl` is the position for one repetition of one test case in a Claude app eval, and resume treats a filled slot as done. A harness failure must not occupy it, or resume will never re-run that case. An errors sidecar file is a suitable home for such failures. A refusal is different: it is a graded outcome, so its failure class (the label for why the attempt failed) is stored in `grade` or in the row's `meta`.